HIPAA readiness and zero data retention (ZDR) are separate Claude API arrangements that work in different ways. With ZDR, customer prompts and responses are not stored at rest after the API response is returned, except where needed to comply with law or combat misuse. With HIPAA readiness, data can be retained, and safeguards protect protected health information (PHI). The two also cover different sets of features, so a feature's ZDR eligibility and its HIPAA eligibility have to be checked separately in the feature eligibility table.